Fatima's LLM gateway rewrites model responses on their way back to Claude Desktop. It drops fields it doesn't know and gives tool calls tidy IDs of its own. Requests look fine, yet the provider's decisions on Claude's actions never reach the session.

For Auto mode checks, those decisions are called verdicts, and the gateway must return two response parts unchanged. The verdicts are in the `safeguard_results` field. When streaming, that field is inside the `delta` object of the `message_delta` event, and in a non-streaming response it is at the top level. The second part is the `id` of each `tool_use` content block. Streaming responses carry it in `content_block_start` events, while non-streaming ones carry it in the `content` array. Fatima should stop filtering `safeguard_results` and stop renaming the IDs, in both the streaming and non-streaming paths.